**Why Claude sometimes sees only "Error executing tool"**

Suppose a room-booking MCP server, built with version 2 of the MCP Python SDK, has a tool named `find_available_rooms`, and Claude gets back nothing except `Error executing tool find_available_rooms`. One cause is an unresponsive booking API. Checks written as `if` statements work on a response that arrived, and here none did. The library making the call raises its own exception, which escapes the tool's function. Because that exception is not a `ToolError`, no explanation travels with it, and Claude can't see the tool's code to work out the cause.